An administrator at an events agency blocked Claude from reading across sessions, and planners promptly lost the conversation that coordinated each project's work. He wants that back without reopening the rest.

The lost feature in Claude Desktop on third-party (3P) is the project chat, where Claude starts a thread for each piece of work. Listing `mcp__session_info__read_transcript` in `disabledBuiltinTools` removes it. He takes that name and `mcp__session_info__list_sessions` out and lists this one instead:

```json
[
  "mcp__session_info__conversation_search"
]
```

In Claude Desktop 20.3155.0 or later, this name turns off both ways of reading other sessions, the search and the list of tasks. It also stops Claude from opening, in a chat, the live artifacts, designs, and slide decks of other sessions. On earlier versions it turns off only the search, so he should check which version the planners run.